Midway through drafting a staff memo in Claude, the HR lead at a furniture factory needs to check how an HR function works in Paycor. She would prefer to type the question the way she would say it to a colleague and stay in the window she has open.

The Paycor WISE Assistant plugin for Claude allows this. It connects Claude to Paycor's workforce intelligence experience and takes requests in natural language, meaning ordinary sentences. Users can do three things with it: ask questions about their workforce, find answers to questions about HR functions, and receive guidance on supported administrative tasks. All three happen without leaving Claude or switching between applications.

The word "supported" sets a limit: the guidance is for administrative tasks that the plugin supports. Her question about an HR function falls under the second use, so she can ask it directly in Claude.